Administrative access can disappear during a Claude Enterprise rollout of role-based permissions if the wrong people are included in the migration. The one case where including them is appropriate is a deliberate plan to substitute custom role permissions for their existing access. Outside that plan, don't switch members who hold the Owner or Admin role to "Custom," since the switch strips their Owner or Admin access.